**`ctx.member` in a computer toolset `confirm` callback**

`ctx.member` is the name of the tool being called, as seen by the `confirm` approval callback of the beta computer toolset in Anthropic's TypeScript SDK. A driver implementing `type` and `key` must be given `confirm`, unless `configs` switches those tools off. The version below prompts a person ahead of every call the driver runs. `MyDesktop` is your driver class, `display` your desktop wrapper, and `askUser()` your prompt function. Read the computer toolset's safety steps before pointing the driver at anything other than a throwaway machine.

```typescript
const desktop = new MyDesktop(display, {
  confirm: (ctx) => askUser(`Allow the "${ctx.member}" tool?`)
});
```